**Why the S&P Global tear-sheet skill saves its data to files**

The tear-sheet skill belongs to the S&P Global partner-built plugin in the GitHub repository anthropics/financial-services. It produces a tear sheet, a one-to-two page company summary delivered as a Word document, from S&P Capital IQ data that it retrieves with MCP tools through the Kensho LLM-ready API MCP server.

Its Intermediate File Rule governs what happens to that data. Everything the MCP tools return has to be saved to structured intermediate files before the document is generated. Those files are then the single source of truth for every number on the tear sheet, and conversation context is not.

The skill instructs Claude to create the working directory at the start of Step 3:

```
mkdir -p /tmp/tear-sheet/
```

A "write-after-query mandate" then sets the timing. As soon as an MCP query step completes, the retrieved data goes into the appropriate file or files, and Claude is told not to hold the writes until all queries have finished. The query plan in each audience's reference file names the files to write after each step.

The contents of these data files stay raw, meaning values exactly as the tools returned them. Margins, growth rates and other derived metrics are not pre-computed there. They are calculated later, in Step 3b, titled Calculate Derived Metrics.

The set of files also varies. The skill serves four audiences: Equity Research, IB/M&A (investment banking and mergers and acquisitions), Corp Dev (corporate development) and Sales/BD (sales and business development). The reference files define which query steps apply to each one, and a file with no relevance to the current audience need not be created.